**permissionDecision**

`permissionDecision` is the key field in the JSON that a Claude Code PreToolUse hook prints to return its decision about a pending tool call. PreToolUse fires before the call, and the hook prints the JSON and exits zero. The field takes `allow` to let the call through, `deny` to stop the call, or `ask` to hand it to the user to decide. A fourth value, `defer`, is rarely used. It applies only to non-interactive `-p` runs where a calling process pauses the tool and resumes it later.